Every morning a support lead at a mobile app company scrolls through several channels of customer comments and writes a digest by hand. The chore eats the first part of his day, and the same chore returns tomorrow.

Fiona Fung, Director of Engineering for Claude Code and Claude Cowork, described a habit at Code w/ Claude SF 2026 that applies here. On the Claude Code team, she said, no matter what question someone is trying to answer, the process is to also ask "Is there a way to automate it?" Her own example was close to the support lead's. Having Claude summarize customer feedback channels every morning went from a ritual she did manually with her coffee to something she had running automatically in the background. The habit pairs with her team's norm of asking Claude first when gathering context.